A freelancer invoicing service lets logged-in users attach their Claude account. The developer reuses the ordinary sign-up code, which searches for a matching email address, and leaves temporary login values on the server afterward.

Adding Claude to a logged-in account changes Step 5 of Sign in with Claude (beta), the step that creates or links the account. Skip the email lookup. Store the ID token's `sub` claim, the user's stable identifier for this OAuth app, on the logged-in account whose ID was saved when the sign-in began. If a different account already holds that `sub`, show an error and don't link.

Clean up after either outcome. Once the link is made or the error is shown, delete the four stored values so nobody can use them again: the account ID, `state`, `nonce` and the code verifier.